Six tool names are left once the seven that begin with `person_` and the seven that begin with `project_` are set aside from a list of 20. Two of them start with add, `add_note` and `add_todo`, and the other four are `about_me`, `full_content`, `save_draft` and `timeline`. They complete the tool list of the Cloze MCP Server, shown in the Claude Marketplace for Cloze Relationship Management.